`respondToBashCommands` is a Claude Code setting for commands typed in bash mode with the `!` prefix. Version 2.1.186 (June 22, 2026) changed `!` commands so that they trigger Claude to respond to the output automatically. Setting the key to `false` in settings.json keeps the previous context-only behavior:

```json
"respondToBashCommands": false
```

Bash mode later gained live file path autocomplete in version 2.1.193 (June 25, 2026).